"I saved my edit an hour ago. Where is it?" a buyer at a stationery maker asks. The developer pulls up the record for the supplier-comparison add-on in Claude, sees a clean scan and last week's timestamp, and nearly answers that the save failed.

With the Claude Enterprise Plugins API, those two fields cannot settle the question. A version saved in claude.ai might be stored and left waiting for its content scan while members keep the served version. The plugin's `content_scan` does not describe that waiting version, and storing it might not change the plugin's `updated_at`.

The reliable move is to read the version itself, which is normally the newest one. The developer takes `latest_version_id` from the plugin, requests `GET /v1/organizations/plugins/{plugin_id}/versions/{version}`, and checks the scan result on that version.